**Q: I've been scraping the markdown table that `/context` prints so I can draw my own usage card. It's fragile. Is there a better way?**

You can stop parsing the table. Version 0.3.232 of the Claude Agent SDK for TypeScript added a structured `context_usage` payload to `/context` result messages, described by a new type named `SDKContextUsage`. It was added so that consumers can render the context-usage card without reading the markdown.

Run `/context` as before, read `context_usage` from the result message, and type it as `SDKContextUsage`. A later release, 0.3.352, added an `id` to each category in this structured usage, so a host can find a row without matching its display name.